The **Password managers** toggle under **Organization settings > Claude in Chrome** is the switch that lets a Team or Enterprise organization use stored 1Password logins in Claude's browser tasks. It is turned on from an Owner or Primary Owner account, after **Enable for your team** has been switched on if it was off. These steps activate 1Password for Claude, a beta for Claude Desktop on macOS that starts disabled on those two plans.